**Q: I came across something called Merch Maker while browsing add-ons for Claude. What is it?**

Merch Maker is a plugin listed on the Claude marketplace at claude.com/marketplace/plugins/merch-maker, under the tagline "Turn an idea into merch". Its job is to design custom merch, meaning branded items such as shirts, hoodies or gifts, together with you and directly in the chat. You describe what you need in conversation, and the design work happens there. The listing has an "Add to Claude" button for adding it. Although the designing takes place in the chat, payment does not: checkout happens on merchmaker.ai.